A weather-alert company runs one summarizer in Kubernetes and another on a plain Unix host. To grant each access to Claude, the developer needs the exact identity name that Idira gives it.

That name is the SPIFFE ID, which a Workload Identity Federation rule on Claude Platform matches. In Idira Secure Workload Access (SWA), you get it by filling in the node group's template. The defaults are:

- Kubernetes: `spiffe://<trust-domain>/<node-group>/ns/<namespace>/sa/<service-account>`
- Unix hosts: `spiffe://<trust-domain>/<node-group>/workload/<identifier>`

With trust domain `prod.example.com`, node group `k8s-nodegroup`, namespace `my-namespace` and service account `my-service-account`, the Kubernetes ID is `spiffe://prod.example.com/k8s-nodegroup/ns/my-namespace/sa/my-service-account`. The Unix host's ID instead ends in `workload/` plus its identifier. These forms are only defaults, so a node group with a custom template produces IDs of a different shape.